# Questions and answers about live artifacts in Claude Desktop on 3P

**What is a live artifact?**
In Claude Desktop on third-party (3P), it is an interactive page that Claude saves on the device.

**Can Claude work on one from Code?**
Yes, in version 20.10192.0 or later, provided that the Code session runs on the user's computer. Claude can make new live artifacts there and change existing ones, even those that came from a chat or task. In **Manual** mode it asks before making one in a Code session, and before the first change to one that it hasn't saved in that session.

**How do I give Claude feedback on one?**
From 20.3155.0, click **Comment** while the live artifact is open beside its chat or task, and your comment lands in the message box for Claude. From 20.10192.0, commenting on the live artifact's own page works too. Claude Desktop opens the chat or task that receives the comment, and if that task is archived or deleted, the comment starts a new task.

**Which export formats exist?**
PDF, HTML and Markdown, through **Export** in the **⋯** menu, in 20.3155.0 or later.

**What can an administrator restrict?**
Three keys each remove something when set to `false`:

- `liveArtifactsEnabled` turns live artifacts off.
- `artifactsClaudeEnabled` stops them from asking Claude (19.9903.0 or later).
- `artifactsConnectorsEnabled` stops them from calling users' connectors (19.9903.0 or later). In 20.10192.0 or later, it also prevents users from sending designs to other apps.